**What outside counsel is asked each week**

Status, deadlines, decisions and budget are the four numbered topics of a standard check-in to an outside firm. The firm reports movement since the last update in `history.md`, confirms its coverage plan and adds dates, addresses decisions needing its input, and flags variance against the budget authorization in `matter.md`. With no decisions pending, that topic drops out and the numbering closes up. Where material and relevant, a fifth ask taken from `matter.md` open questions follows, such as requesting the latest draft of a motion to dismiss. This structure is the email skeleton of oc-status, in Anthropic's litigation-legal plugin (anthropics/claude-for-legal).